Priya administers Claude Enterprise for a construction company. She blocked mobile access for the whole organization, then gave three site supervisors a custom role set to No restriction, hoping to exempt them. Their phones stayed blocked.

That is how the Mobile app restriction setting works: when the organization setting and a user's custom roles differ, the most restrictive option applies. A role can add to the organization's restriction but can't loosen it, and a single restricting role is enough to block someone.

To block everyone except the supervisors, Priya reverses the arrangement. She leaves the organization at No restriction, assigns a custom role with a restriction to a group that contains everyone else, and changes each of those people's role to Custom on the Members page. The supervisors stay out of that group. Restricting by role is available only on Enterprise plans.